An artifact in Claude Tag is a web page that a session publishes. It is hosted on claude.ai, and the link is posted in the Slack thread. The page stays available after the session's sandbox, the isolated environment where the thread's work runs, is released. Anyone with access to the source Slack channel can open it. In a public channel, that covers everyone in the workspace.